On a fresh container, a data engineer named Noor starts the process that should run Claude's sessions for her analytics team. It exits at once with an error that names `/workspace`, a directory she never asked for. She is running as an ordinary user, and the directory doesn't exist.

The process is the runner of a Claude Code self-hosted environment, in public beta on Team and Enterprise plans. The runner checks out repositories under a base directory. When `claude self-hosted-runner` is started without `--base-dir`, that directory is `/workspace`, which works only if it already exists and is writable, or if the runner is started as root. A runner that can't create or write to its base directory exits at startup with an error naming the directory, and it doesn't register.

Noor can pass `--base-dir` with an absolute path that her user can write to or create, dedicated to the runner.